Two branches clutter the tool loop of a crossword-clue checker written in Go. One re-sends the request when a response stops with `pause_turn`, which signals that a server-side tool hit its iteration limit. The other guards against acting on a tool call that ended partway because the response reached `max_tokens`. The maintainer would like to delete both.

Switching to the Anthropic Go SDK's beta tool runner (`BetaToolRunner`) makes that possible, since it covers these two stopping cases without developer code. After a `pause_turn`, the runner resumes by itself. A tool call that `max_tokens` cut off is not run. The runner is created with `client.Beta.Messages.NewToolRunner`, given the tools and an `anthropic.BetaToolRunnerParams`, and `RunToCompletion()` drives it until Claude produces a final response. It is a beta feature, recommended over a manual loop.